A release manager at a bank's software group is asked to sign off on letting AI-built tools run in the business. His worries are practical. He asks how the software is run, how credentials are treated, and whether an unchecked edit could reach live users.

Tines 3B, an enterprise AI platform powered by Claude, speaks to each worry under the heading "Deploy with confidence" in its Claude Marketplace listing. It runs software with isolated execution and with secure credential handling. Proposed changes stay separate from production, the live environment, "until they're reviewed and approved." Both steps are named, so a suggested change waits outside production until it has been reviewed and has also received approval.